Sergei sent a Claude Code task to the background in an offline container with `--dangerously-skip-permissions`, and later found it waiting for approvals. His only record of accepting the bypass warning is `skipDangerousModePermissionPrompt` in the project's `.claude/settings.local.json`.

That location isn't enough for a background session, which honors acceptance recorded in user or managed settings. With the key set only in `.claude/settings.local.json`, the session starts with the bypass request ignored:

- With `--permission-mode bypassPermissions` or `--dangerously-skip-permissions`, it starts in Manual mode instead, which is what Sergei saw.
- With `--allow-dangerously-skip-permissions`, `bypassPermissions` is left out of its `Shift+Tab` cycle.

The fix is to add this line to `~/.claude/settings.json` and then start a new background session:

```json
"skipDangerousModePermissionPrompt": true
```